**Comparison: how `/research` and `/explain` take their input**

The command-development skill in Anthropic's plugin-dev plugin contains two sample Claude Code slash commands that handle arguments differently. Each is a Markdown file whose frontmatter has an `argument-hint` field documenting the expected input.

| | `/research` | `/explain` |
|---|---|---|
| File | `.claude/commands/research.md` | `.claude/commands/explain.md` |
| Hint | `argument-hint: [topic]` | `argument-hint: [file-or-function]` |
| Model line | `model: sonnet` | none |
| First body line | `Research best practices for: $ARGUMENTS` | `Explain @$1 in detail` |
| Sample call | `/research API authentication patterns` | `/explain src/utils/cache.ts` or `/explain AuthService.login` |

A research topic is free text, and `/research` accepts it through `$ARGUMENTS`, as the skill's `/quick-fix` sample does for an issue description. The `/explain` command names one target, and `@$1` references its first positional argument with the @ file syntax.

The requested output differs as well. With `/research`, Claude is told to cover the project's current state, industry standards, a comparison of the project's approach with those standards, and recommendations that include action items with priority and effort estimates. With `/explain`, Claude is told to give an overview, a step-by-step walkthrough, inputs and outputs, edge cases and usage examples, pitched at a junior engineer.

For positional arguments in general, the skill gives two patterns. The single argument pattern pairs `argument-hint: [target]` with `$1` and is for file operations and targeted actions. The multiple arguments pattern is for workflows, deployments and comparisons:

```markdown
---
argument-hint: [source] [target] [options]
---

Process $1 to $2 with $3...
```